**Where does the Claude Office add-in actually load from for government users, and where do the chats go?**

For Claude for Microsoft 365 in Claude for Government (currently early access), both answers point to your agency's Claude for Government host. Office loads the add-in from that host, and the add-in sends its sign-in traffic and its chat traffic there too. Office learns the address from the add-in's manifest, which is a small XML file that tells Office where to load the add-in from. The Claude for Government host is written into that file, so the manifest you deploy determines which host Excel, Word, and PowerPoint use for the Claude pane.